**Why a scheduled run in Claude may wait or skip a tool**

A morning brief that is still pending, or that completed without using one of your connected apps, may have hit an approval request. Claude reaches calendars, email and CRMs through connectors, and a connector tool can require your go-ahead. If that happens in the middle of a recurring run, Claude may either hold until you respond or complete the work minus that tool. This behavior applies to scheduled tasks, the Claude feature for recurring work.